**Checking `server_tool_use` and `mcp_tool_use` for a matching result**

`server_tool_use` marks a server tool call and `mcp_tool_use` marks an MCP connector call in a Claude Messages API response. Either one lacks a result when no later block in the response carries its `id` as `tool_use_id`. The API runs such a call when your next request arrives. This Python function finds them in a response's content, given as dictionaries:

```python
def calls_without_result(blocks):
    return [
        block for i, block in enumerate(blocks)
        if block["type"] in ("server_tool_use", "mcp_tool_use")
        and not any(
            later.get("tool_use_id") == block["id"]
            for later in blocks[i + 1:]
        )
    ]
```